When a spend limit is holding a member back in Claude Enterprise, the admins who can raise it from within a team's report are those with billing permission. The report in question is the smart report, which covers a team's work in Claude and its cost, and which Anthropic announced as generally available in an article dated October 28, 2026.